A stargazing app's developer wrote a health check that fetches the Claude workspace's settings, sees the right bucket ID, and reports "storage live." A teammate asks whether that shows any data moving.

It doesn't. For customer-owned storage in Enterprise Frontier Safeguards (EFS, in beta), an Admin API attach takes effect some time after the request succeeds, and neither the `active` status nor a read-back of the workspace reveals when. The evidence is in the Amazon S3 bucket itself: new objects arriving under `slab/` or `safeguards-data/slab/`. The health check should watch those prefixes, while the app sends only test requests with no sensitive data until 10 minutes after the first new object arrives.

One case defeats this check. If a different workspace already sends data to the same bucket, new objects don't show that this attach is working. Ask your Anthropic account team before sending real traffic.